A team lead is about to approve a colleague's new agent for their Claude Code plugin and wants a way to judge the instructions before merging.

Plugin-dev's system prompt design guide offers two checks. The completeness test asks whether the agent can handle each of these from the system prompt alone: typical task execution, the edge cases mentioned, error scenarios, unclear requirements, large or complex inputs, and empty or missing inputs.

The clarity test is done by reading the prompt and asking four questions. Can another developer understand what this agent does? Are the process steps clear and actionable? Is the output format unambiguous? Are the quality standards measurable?

She goes through the six completeness items one by one, notices that nothing covers an empty input, and sends the prompt back with that gap and her answers to the four clarity questions.